**`status` of an MCP task in Claude Code**

`status` is a required field on a task, the object a Model Context Protocol (MCP) server returns for long-running work. Claude Code accepts five values: `working`, `input_required`, `completed`, `failed`, and `cancelled`. While the value is `working`, Claude Code keeps polling. An unknown value has different effects depending on where it appears. In the first answer to `tools/call`, it produces the `Unsupported result type` error. In a later `tasks/get` response, Claude Code asks the server to cancel the task and reports it to Claude as failed.